**Creating, fetching and updating a Bedrock session in Go**

One response type, `*anthropic.BetaManagedAgentsBedrockSession`, covers three everyday session tasks in the beta Bedrock namespace of anthropic-sdk-go. Creating a session posts to /v1/sessions. Fetching one sends a GET to /v1/sessions/{session_id}, and updating one sends a POST to that same ID path. The matching Go methods on `client.Beta.Bedrock.Sessions` are `New`, `Get` and `Update`.

```go
var newParams anthropic.BetaBedrockSessionNewParams
session, err := client.Beta.Bedrock.Sessions.New(ctx, newParams)

var query anthropic.BetaBedrockSessionGetParams
session, err = client.Beta.Bedrock.Sessions.Get(ctx, sessionID, query)

var updateParams anthropic.BetaBedrockSessionUpdateParams
session, err = client.Beta.Bedrock.Sessions.Update(ctx, sessionID, updateParams)
```